Three kinds of made-up information are barred from a prospecting run: email addresses, phone numbers and facts about competitors. The ban holds at every stage, from the initial market research through list building, outreach drafting and CRM logging. It is one of the gates that Anthropic wrote into grow-pipeline, the skill in its small-business plugin that instructs Claude on filling a business owner's sales funnel.